Some turns in a Claude Code background session contain no readable text. Before v2.1.205, such a turn reset the state displayed for the session, and after that release the session held on to whatever state it already had. The label that had been applied in those cases was `Working`, shown in agent view, the research-preview screen opened with `claude agents`.